`anthropic.MessageBatchSucceededResult`, `anthropic.MessageBatchErroredResult`, `anthropic.MessageBatchCanceledResult` and `anthropic.MessageBatchExpiredResult` are the four outcome types for a request in the Claude Message Batches API, as modeled by the Anthropic Go SDK. A type switch on `result.Result.AsAny().(type)` tells them apart, where `result` is one item from the results stream. The expired case calls for action: that request needs to be resubmitted.

```go
result := stream.Current()
switch result.Result.AsAny().(type) {
case anthropic.MessageBatchSucceededResult:
    fmt.Println(result.CustomID, "succeeded")
case anthropic.MessageBatchErroredResult:
    fmt.Println(result.CustomID, "errored")
case anthropic.MessageBatchCanceledResult:
    fmt.Println(result.CustomID, "canceled")
case anthropic.MessageBatchExpiredResult:
    fmt.Println(result.CustomID, "expired - resubmit")
}
```